`create_model_customization_job` launches an Amazon Bedrock finetuning job. The August 2024 Claude Cookbook tutorial for Claude 3 Haiku calls it in Python on a `boto3` client for the `bedrock` service, with `customizationType` set to `"FINE_TUNING"`. The `roleArn` argument takes an AWS service role ARN, `trainingDataConfig` points to the dataset on S3, and `outputDataConfig` points to an S3 output path.

```python
bedrock = boto3.client(service_name="bedrock")
bedrock.create_model_customization_job(
    customizationType="FINE_TUNING",
    jobName=job_name,
    customModelName=custom_model_name,
    roleArn=role,
    baseModelIdentifier=base_model_id,
    hyperParameters={
        "epochCount": f"{epoch_count}",
        "batchSize": f"{batch_size}",
        "learningRateMultiplier": f"{learning_rate_multiplier}",
    },
    trainingDataConfig={"s3Uri": f"s3://{bucket_name}/{s3_path}"},
    outputDataConfig={"s3Uri": output_path},
)
```